**Q: Porting code to Managed Agents. Is mounting into the sandbox the only route for a file I stored with the Claude Files API?**

It's one of two. Managed Agents can mount the file in the session's sandbox, or you can refer to the file's `file_id` in a `user.message` event. The `file_id` is the unique identifier returned when the file was uploaded.

Usage differs by product, so review this part of your port. In the Messages API, the ID goes in a `document`, `image` or `container_upload` block. In Managed Agents, you pick between the sandbox mount and the `user.message` event. Neither route ties the file to that session: files are scoped to the workspace, and any API key with access to it can access them.